**I've turned on cache diagnostics for my Claude API calls. Which field do I read, and what does it tell me?**

Read `diagnostics.cache_miss_reason.type` on turns after the first. Cache diagnostics, available on platforms that have it, compares the current request with the previous one server-side, and this field names the area where they diverged: the model, the system prompt, the tools, or the message history. If it points at the tools, for example, check whether your tool list was added to, trimmed or reordered between calls.

The comparison depends on sending a `diagnostics` object with every request, using `previous_message_id: null` first and the previous response's `id` afterward. Two values, `previous_message_not_found` and `unavailable`, name no divergence because no comparison took place.